"Enable Team Chat" is step 3 of the Environment Setup guide in the Zoom plugin's team-chat skill (Anthropic's knowledge-work-plugins repository), and it applies only to the Chatbot API. Apps that use only the Team Chat API, which handles user-level messaging, can skip it. The step happens on the app's Features page, Surface tab: check Team Chat under "Select where to use your app", then fill in Home URL with the app's home page and Domain Allow List with the URLs the Zoom client should accept.